**Someone edited a document in our memory store. Can the Anthropic Terraform provider's memory data source tell me when it happened and who did it?**

It tells you when directly, and it points you to who. On `anthropic_beta_memory`, the read-only `updated_at` attribute gives the time the memory was last changed, and `created_at` gives the time it was created. Both are Strings in RFC 3339 format.

To find out who made the change, go to the memory version. The data source's `memory_version_id` attribute (`memver_...`) references the version that holds the memory's current content, and the `created_by` field on that version shows who made the change.